TTFT, or time to first token, can rank two Claude models differently from time to first visible output, the moment when something appears for the user to read. The gap comes from thinking. A candidate model that thinks before its first output gives a later first visible output even when its TTFT is shorter. A TTFT comparison on the Claude API therefore does not settle which model shows text first.